**Q: The 256-tool cap on Terraform-managed Claude agents is per toolset, yes?**

It is a total, not a per-toolset figure. The `tools` argument of the `anthropic_beta_agent` resource in the Anthropic Terraform provider lists the tool configurations available to a Managed Agents agent, and it allows a maximum of 256 tools across all toolsets. If you combine several toolsets in the list, their tools count together toward that one limit. The argument is optional and takes a list of objects, as in the provider's documented example, which has a single entry:

```terraform
tools = [{ agent_toolset_20260401 = {} }]
```